While writing internal docs for a fleet-maintenance assistant, an engineer finds two descriptions of the log that records when Anthropic staff access the company's data, and they don't quite agree. His company offers Enterprise Frontier Safeguards (EFS) to its customers and runs some of that traffic on AWS.

The log is Access Transparency, a Compliance API record of access to your data by Anthropic personnel, for everything that Access Transparency covers. For a company offering EFS to its customers, a set of workspace-level rules takes precedence over the general Access Transparency rules, and over the EFS guide's instructions for checking it, wherever they differ. Under these rules it turns on permanently, one workspace at a time.

The workspace-level rules hold on Claude Platform, Claude Platform on AWS, and Claude Models on Google Cloud (Anthropic managed), so his AWS traffic falls under them.